The `anthropic-beta` header gates beta features of the Claude API. In the Anthropic C# SDK, such a feature is turned on by putting its flag in the `Betas` list of the request. The request object must be the `MessageCreateParams` from `Anthropic.Models.Beta.Messages`, not the same-named non-beta class, and it is sent through `client.Beta.Messages.Create(...)`. Here `<beta-flag>` stands for the feature's actual flag:

```csharp
using Anthropic;
using Anthropic.Models.Beta.Messages;

AnthropicClient client = new();

var request = new MessageCreateParams
{
    Model = "claude-opus-5-6",
    MaxTokens = 4096,
    Betas = ["<beta-flag>"],
    Messages = [ new BetaUserMessageParam { Content = "..." } ],
};
var response = await client.Beta.Messages.Create(request);
```